A `503` response from the Claude Tag API (beta, Claude Enterprise only) doesn't say whether the change was stored. On a Slack channel setup request it has no error code, and the channel might already be set up. On a request that adds a credential or domain entry, the resend reveals the outcome: if the first request was stored, the resend returns `credential_already_exists` or `domain_already_exists`.